**Our old workspace had Anthropic's reviewers looking at flagged activity. Since it predates EFS, it keeps that review after we convert it, doesn't it?**

It doesn't. Turning on Enterprise Frontier Safeguards (EFS) turns off Anthropic Human Review for new and existing workspaces alike. Human Review is an Anthropic team's review of what safety monitoring finds, and an EFS workspace on Claude Platform runs without it.

You can see the result in the Claude Console. Open the Workspaces page, bring up the workspace's side panel, and read **Case review by**. A correctly set up EFS workspace shows one of two values there: **My organization** or **My organization (approved user profiles only)**.